Dmitri runs a startup making bicycle cargo racks. He has a napkin sketch of a new hinge and asks whether Claude could invent fifty shapes for it so that he can pick one.

The design-space-explore skill in the Claude for Manufacturing plugin will not do that, because it does not design from scratch. It takes a model the engineer already has and generates variants of it by applying changed parameters in Autodesk Fusion. The skill gives its reason for the limit: that constraint "is what makes the output trustworthy and reviewable rather than a pile of new geometry nobody asked for." Dmitri's sketch is not a valid starting point. He first needs an actual model of the hinge open in the Fusion desktop app, and the skill can then produce variants of that model.